# Troubleshooting: SSH Code sessions in Claude Desktop after the 20.3155 update

**Symptom.** Computers updated to Claude Desktop v20.3155.0 or v20.3155.1 (both 2026-12-24), or to v20.3155.2 (2026-12-28), and Code sessions on an SSH host no longer start.

**Check the Claude Code version on the host.** All three builds bundled Claude Code 2.1.358 and share one set of release notes, those of 20.3155.1. That release raised the version that SSH hosts need to 2.1.358. The SSH helper didn't change: it was the same as in 19.39161.1. Administrators who install Claude Code on their hosts themselves, or serve it from their own mirror, had to add 2.1.358 before computers updated. Until they did, sessions on those hosts might not start.

**If you couldn't add 2.1.358 right away.** Third-party (3P) deployments had some room until an update in January. How much depended on how Claude Code reached the host:

- Through the organization's own launcher, 2.1.345 or later still worked.
- In the folder for `sshHostProgramsPreinstalled`, 2.1.347 or later still worked.
- From the organization's own mirror, only 2.1.358 would do.

**Related symptom: hooks ran on the host, but nobody sent a message.** This was an intended change for 3P deployments in v20.3155.1. In a new Code session over SSH or in WSL, Claude Code could now start as soon as a person typed in a trusted folder. Hooks and MCP servers can therefore run there, and the host receives the model provider's credential, even when the person never sends anything.